An astronomy club's observing-planner agent once held a well-tuned list of telescope calibration steps, since replaced by a shorter one. The volunteer developer has scanned the change history and knows the ID of the snapshot he wants. What remains is reading that snapshot's text.

Claude Managed Agents memory stores (public beta) keep an immutable memory version, with a `memver_...` ID, for every mutation to a stored file. One version is fetched by its ID together with the store it belongs to. In the Python SDK:

```python
version = client.beta.memory_stores.memory_versions.retrieve(
    version_id, memory_store_id=store.id
)
print(version.content)
```

The version ID goes first and the store is named with `memory_store_id`; the text is in `version.content`. Calling `memories.retrieve` would not help here, because it always returns the memory's current head. A version that has been redacted has had its `content` cleared.